**Built-in roles and Custom roles: surface access in Claude Enterprise**

Built-in roles and Custom roles treat surfaces differently in Claude Enterprise. A surface is a place where members use Claude, such as Claude chat, Claude Cowork or Claude Code. Anyone on a built-in role receives every surface that the organization has switched on, with no separate grant needed. A member on a Custom role receives a surface only after it has been granted to that role. Switching a surface on therefore reaches built-in-role members directly and reaches Custom-role members only through a grant.